A water-pump manufacturer's engineers liked their vendor's Claude-based coding assistant enough to start their own project: an internal parts-lookup bot that calls the Claude API itself. The lead developer budgets several weeks for a second review by Anthropic, because the first approval came through the vendor's link.

That time can come off the schedule. The approval a company receives through a vendor's link to the Verification Portal, Anthropic's site for applying to programs, also covers requests that the company sends to Anthropic itself. No second approval is needed. Setup for those direct requests follows the Finish setup steps on the main Enterprise Frontier Safeguards (EFS) apply page. EFS is in beta and is for the organization's internal use only, unless Anthropic approves the company to offer EFS to its customers.